**I just created a Linked billing app. Why can't my customers connect yet?**

*New to Claude Platform OAuth here. The app exists in the Claude Console, but I can't work out how to let real customers link their organizations.*

Every new Linked billing app (a beta feature of Claude Platform) begins in testing. During that stage, the only people who can link an organization to it are test users, meaning people you have named on the app's list. Opening the app to customers takes two actions from you: prove your domain and publish the app. Anthropic then reviews it. One exception applies to that last part: when Anthropic invoices your organization for its API usage, the app skips the review.